With forty teas in her catalog, Mei can't scan every sales line each month and wants to know which ones deserve a look. The growth-pulse skill in Anthropic's small-business plugin gives Claude two standing instructions for its product performance view. Claude should always name the top 3 and bottom 3 products by revenue. It should also flag any product whose revenue moved more than 25% in either direction.

Because the rule runs both ways, a jasmine blend up 40% gets flagged just as an oolong down 30% does, even if neither ranks among the top or bottom three. A tea that moved 10% does not meet the flagging rule. The skill's thresholds file presents its cutoffs as small-business defaults that should be tuned to the owner's actual targets.